After a dependency upgrade, a backend developer at a ticketing company notices that the code he chains onto Claude's asynchronous replies runs on different threads than before. During a sales rush, some of that work even shows up on the thread that made the call.

Both observations match a change in the Anthropic Java SDK. Version 3.12.0 (2026-11-20) moved async requests, and the callbacks chained onto the futures they return, to a dedicated pool of up to 64 threads. Previously they ran on the HTTP client's threads or the common pool. The pool has a ceiling: when all 64 threads are busy, work runs in the thread that submits it, which can be the calling thread. If his callbacks block, he should pass his own executor with the `completionExecutor` client option, added in the same release.